**Only the newest models?**

*We still run `claude-sonnet-4-6` and `claude-haiku-4-5-20251001`. I heard Claude Managed Agents tools require a Claude 5 model. Must we upgrade first?*

No upgrade is required, because both of your models are supported. The supported list reaches back to `claude-sonnet-4-6`, `claude-haiku-4-5-20251001`, `claude-opus-4-8` and `claude-opus-4-5-20251101`, among others. It also includes newer models such as `claude-opus-5-6`, `claude-sonnet-5-6`, `claude-haiku-5-5`, `claude-fable-5-2` and `claude-mythos-5-2`.

The feature has beta status, with beta header `managed-agents-2026-04-01`, on three platforms: the Claude API, Claude Platform on AWS and Amazon Bedrock. Amazon Bedrock lacks the web fetch and web search tools; for search there, an agent can use AWS's Web Search Tool through Amazon Bedrock AgentCore Gateway.